`--transform` and `-r` (long form `--raw-output`) work as a pair in the Anthropic CLI (`ant`) when a script needs one string from a Claude API response. The first applies a GJSON path, an expression that selects part of the JSON. The second prints the selected value without quotes if it is a string, following jq's behavior. This command creates an agent, a beta resource, and stores its ID:

```sh
AGENT_ID=$(ant beta:agents create --name "My Agent" --model '{id: claude-sonnet-5-6}' \
  --transform id -r)
```